**Q: If we train everyone thoroughly on how the agent works, adoption should take care of itself, right?**

Anthropic's forward deployed engineering (FDE) team says otherwise. Its playbook for taking agents to production holds that training is not enough on its own and that a rollout needs a change management plan too, because explaining how an agent works often does not change how people work. The FDE advice is to take each group of users and explain why they should use the agent. That explanation covers three points: what gets easier for them, what changes in their day, and what stays with them.